Pause for a minute before troubleshooting a failed first verification in the Verification Portal for Claude Platform, since AWS, Google Cloud or Azure can need that long to apply what you set up. Then click **Try again**. A repeat failure sends you to the likely causes printed under the error, and you can reopen the setup through **Back to instructions**. This sequence is for the message “Couldn’t verify access” seen while linking an account.